`--update-labels` is the gcloud CLI flag that prepares an existing Google Cloud KMS key for use as a Claude customer-managed encryption key (CMEK). It sets the Anthropic organization label and leaves the key's current labels in place:

```bash
gcloud kms keys update <your-key-name> \
  --project=<your-project-id> \
  --location=<region> \
  --keyring=<your-keyring-name> \
  --update-labels=anthropic-org-<ORGANIZATION_UUID>=true
```

Use your lowercase Anthropic organization ID for `<ORGANIZATION_UUID>`. The other four placeholders can be read from the key's full resource name. Once the label is set, the next task is granting Anthropic's service account access to the key.